**Does the hosting option in Microsoft Foundry change my computer use models?**

*Our UI testing bot runs on Claude Opus 4.7, and we're looking at the Azure-hosted option. Can it move unchanged?*

No. Hosting matters, and Claude Opus 4.7 isn't listed for the computer use tool on Microsoft Foundry (hosted on Azure). The only beta model there is Claude Haiku 4.5.

On the Azure-hosted option, the tool (screenshot, mouse, and keyboard control through the Messages API) is available for seven models: Claude Opus 5.5, Opus 5, Opus 4.8, Sonnet 5.6, Sonnet 5.5, Sonnet 5, and Haiku 5.5. Microsoft Foundry (hosted on Anthropic) has a longer list, which includes Opus 4.7 in beta.